**Q: Python SDK. How do I upload a PDF to Claude's file storage and get its ID?**

Call `client.files.upload()` from the Anthropic Python SDK, which uploads to the Files API, the part of the Claude API that stores files. The `file` argument takes a tuple of three items: the name, the open file object and the format. The file ID is in the `id` attribute of the result.

```python
import anthropic

client = anthropic.Anthropic()

with open("handbook.pdf", "rb") as f:
    uploaded = client.files.upload(
        file=("handbook.pdf", f, "application/pdf"),  # name, file, format
    )

file_id = uploaded.id
```

Here the PDF is opened with `"rb"` and its format is `"application/pdf"`. Save `file_id` on your server, because later requests about this handbook send it in place of the file.